When an administrator asks Claude to change something in nCino Mortgage, two questions arise: whose permissions apply, and whether the change is recorded. The permissions are the ones the user already holds, and the record goes into the audit trail, with both rules covering every action. These are the claims made in the Claude marketplace listing for nCino Mortgage Admin MCP, the plugin through which Claude takes those actions.